The compliance and legal seat is a middle-office function in Anthropic's guide "The AI investment firm". In the guide's operating model, Claude takes on two kinds of work for this seat, alert case prep and first-pass reviews. The call on each case stays with the compliance and legal team, and negotiation stays with it as well.